**Q: Quick way to confirm a bearer secret reference works on the self-hosted Agent Proxy?**

Test the reference (a credential saved as `secret:<id>`, with its value kept on the proxy's side) from a session. Choose a read-only path on the target host that answers 401 without the token. Start a new session on one of your runners and send this prompt, with that path in place of `<path>`:

```text
Run curl -sS -o /dev/null -w '%{http_code}\n' https://api.example.com/<path> and tell me what it prints.
```

A 200 means the token works. For a 401, check three things: the value stored on the proxy's side, its `Bearer ` prefix, and the connector's **Allowed websites** field. The prefix matters because the stored value is the whole header value.